**Q: We're a small team debating whether to write our own agent loop. I assume a company as specialized as Greptile built its own from scratch?**

It thought about doing so and decided against it. Greptile, an AI code review company with a team of 10 engineers at the time of Anthropic's case study, considered building its own agent harness, meaning the infrastructure that orchestrates a model and its tools. It picked the Claude Agent SDK as the orchestration layer instead. Co-founder and CEO Daksh Gupta explained the reasoning: "It became clear to us that the value was to spend all of our time building better tools for code review." The SDK let the team concentrate on its domain expertise rather than on infrastructure.